**Q: Is there a start date for Claude Science plugin spend? Trying to work out which bucket earlier usage lands in.**

Yes, the date is December 18, 2026. Any use of the Claude Science plugin in Claude before that date counts as Chat or Cowork spend, not as Claude Science spend.

For plugin use from that date on, the general rule applies: once Claude uses one of the plugin's tools or skills in a chat, the rest of that reply counts as Claude Science spend. Replies that don't use the plugin still count as Chat or Cowork spend, as does plugin use in organizations with restrictions such as HIPAA or customer-managed encryption keys.